**Why tool events in Claude Code point at different spans**

Following the span IDs on Claude Code's two tool events leads to different places in a beta OpenTelemetry trace. When a terminal permission prompt answer, an Agent SDK `canUseTool` callback, a permission rule, or the permission mode settles a call, the event's IDs lead to the span for time spent waiting on permission, `claude_code.tool.blocked_on_user`; that event is `tool_decision`. When a tool result is reported in the main session, and not within a subagent or Code Mode, the IDs lead to the turn's root span, `claude_code.interaction`; that event is `tool_result`.